# Troubleshooting: a List External Keys call ported to AWS or Google Cloud

**Situation.** A curl command for List External Keys (`GET /v1/organizations/external_keys`, which lists the external key configs in the caller's organization) was written for `api.anthropic.com`. It has been moved to a cloud platform and does not behave as expected. Compare it with the form for that platform.

**On Claude Platform on AWS**, the request looks like this:

```bash
curl https://aws-external-anthropic.$AWS_REGION.api.aws/v1/organizations/external_keys \
    -H 'anthropic-version: 2026-10-21' \
    --aws-sigv4 "aws:amz:$AWS_REGION:aws-external-anthropic" \
    --user "$AWS_ACCESS_KEY_ID:$AWS_SECRET_ACCESS_KEY" \
    -H "x-amz-security-token: $AWS_SESSION_TOKEN" \
    -H "anthropic-workspace-id: $ANTHROPIC_AWS_WORKSPACE_ID"
```

- Check that `$AWS_REGION` is set, since it appears in both the host name and the signing string.
- Confirm that the call is signed with SigV4, AWS's request-signing scheme, through `--aws-sigv4` and `--user`.
- Look for the session token in `x-amz-security-token` and the workspace ID in `anthropic-workspace-id`.

**On Google Cloud (Anthropic managed)**, the request looks like this:

```bash
curl https://claude.googleapis.com/v1/projects/$ANTHROPIC_GOOGLE_CLOUD_PROJECT/locations/global/claudeOrganization/invoke/v1/organizations/external_keys \
    -H 'anthropic-version: 2026-10-21' \
    -H "Authorization: Bearer $(gcloud auth application-default print-access-token)"
```

- Verify the full path. The project comes first, followed by `/locations/global/claudeOrganization/invoke`, and then the usual `/v1/organizations/external_keys`.
- Check the bearer token. It is the output of `gcloud auth application-default print-access-token`, where the direct call to `api.anthropic.com` uses `$ANTHROPIC_API_KEY`.

**The version header.** List External Keys treats `anthropic-version` as optional. Both commands above include it with the value `2026-10-21`, so if your script sends the header, compare its value for typos.